The Anthropic Rust SDK doesn't have client-side MCP helpers, the functions that other Anthropic SDKs offer for converting between Model Context Protocol (MCP) types and Claude API types. Rust code can still use the tools of a remote MCP server by setting the `mcp_servers` API parameter. That parameter belongs to the MCP connector, a beta feature that reaches remote servers directly from the Messages API without a separate MCP client.